Legacy Zero Data Retention (ZDR) changes how an organization handles `workspace_created_incomplete`, an error from the Admin API workspace create request in Enterprise Frontier Safeguards (EFS, beta on Claude Platform) customer-owned storage setup. The error's message usually says to update the workspace named by `error.details.workspace_id`. If the organization has Legacy ZDR and the message says that, archive that workspace and create a new one instead of updating it.